client-setup belongs to the Whatagraph Marketing plugin for Claude and sets up one view of a client's marketing in Whatagraph, so that every answer uses the same numbers. It rolls many ad accounts into one data source and puts spend next to revenue or leads. It also defines ROAS (return on ad spend), CPA (cost per acquisition) or CPL (cost per lead) once.